**`drawImage()` and HiDPI displays in the Zoom Layers API**

`drawImage()` in the Zoom Apps SDK Layers API has no direct support for HiDPI image sizes. The partner-built Zoom plugin's Layers API reference, in Anthropic's knowledge-work-plugins repository, lists four steps for HiDPI or Retina screens. First, draw to the canvas using the scaling ratio, `window.devicePixelRatio`. Second, divide that ratio out of the x and y coordinates handed to `drawImage`. Third, keep the ratio for width and height. Fourth, a full-screen image may have to be drawn by tiling the screen.